**Worked example: locating a jump in token usage on Claude Platform (Python SDK)**

An organization notices higher consumption in the first week of September 2026. It has three environment workspaces: development with lower rate limits for experiments, staging with production-like limits for pre-production tests, and production with full rate limits and monitoring for live traffic. It also has a Claude Code workspace, which Anthropic created automatically when a member first signed in to Claude Code with a Claude Console account.

To see which one grew, an engineer queries the Usage and Cost Analytics API through the Python SDK's `beta` namespace:

```python
import anthropic

client = anthropic.Anthropic()

# Replace each placeholder with the real workspace ID.
DEV, STAGING, PROD, CLAUDE_CODE = "wrkspc_...", "wrkspc_...", "wrkspc_...", "wrkspc_..."

rows = client.beta.organization.analytics.usage.list(
    workspace_ids=[DEV, STAGING, PROD, CLAUDE_CODE],
    group_by=["workspace_id"],
    time_bucket_width="1d",
    starting_at="2026-09-01T00:00:00Z",
    ending_at="2026-09-08T00:00:00Z",
)

for row in rows:
    print(f"{row.starting_at} {row.group.workspace_id}: {row.usage.total_tokens}")
```

The filter names the four workspaces, the grouping separates them, and the `"1d"` width yields daily figures between the two timestamps. Looping over `rows` prints a start time, workspace ID and token total for each row.

**Reading the output.**

* Growth in development suggests checking whether its lower rate limits were set, since a workspace without its own limits matches the organization's.
* Growth in staging points to pre-production tests, which run under production-like limits.
* Growth in production concerns live traffic.
* Growth in the Claude Code workspace comes from Claude Code, whose keys, usage and rate limits are isolated there. Admins can cap its share of the organization's limits on the Rate limits page of the Claude Console.